**The `fast-mode-2026-02-01` beta is unnecessary on Google managed Claude**

`fast-mode-2026-02-01` isn't needed for fast mode on Claude Models on Google Cloud (Google managed), and sending it there breaks refusal fallback. Any standard-speed request that includes the beta returns a 400 error. In client-side fallback, the SDK middleware would send the beta again on its retry, so a standard-speed retry would hit that error. Leave the beta out both for client-side fallback and for retries you code yourself.